`/v1/environments`, `/v1/agents` and `/v1/sessions` are the three endpoints that a raw HTTP client uses to begin work with Claude Managed Agents (beta `managed-agents-2026-04-01`). All three sit under `https://api.anthropic.com` and receive a `POST`. The first creates an environment, the second creates an agent, and the third starts a session. A session body ties the other two together: its `agent` field references the agent and its `environment_id` field references the environment.

```json
{
  "agent": { "type": "agent", "id": "agent_abc123", "version": 1 },
  "environment_id": "env_abc123",
  "async_tools": { "type": "enabled" }
}
```